A Google Workspace OAuth 2.0 web-application client is required when Google Workspace is the identity provider for Claude apps gateway, as it is in the Google Cloud example deployment. Have the client ready before you start deploying. Register it with this redirect URI, replacing `<gateway-host>` with the gateway's hostname:

```
https://<gateway-host>/oauth/callback
```

The client's ID and secret are supplied through the `client_id` and `client_secret` fields of the `oidc` block in `gateway.yaml`.